**Two columns for roles in an access report**

A report on Claude Enterprise members needs separate columns for custom roles and built-in levels, since neither reveals the other. Custom role-based access control (RBAC) assignments come from List roles in the Claude Compliance API. The built-in level within the listed organization is `primary_owner`, `owner`, `admin`, `membership_admin`, `billing`, `developer`, `claude_code_user`, `managed`, or `user`, and each user record carries it as `organization_role`.